`COMPOSE_PROJECT_NAME` and `COMPOSE_FILE` describe a customized stack to Compose when you restart self-hosted Claude Managed Agents on Docker Compose after a full disk. Export the first if the stack has a custom project name. Set the second if the stack uses extra Compose files, and name every file in it, counting `docker-compose.yml` and any `docker-compose.override.yml`:

```bash
export COMPOSE_FILE=docker-compose.yml:docker-compose.egress.yml
```